An open-source maintainer was describing a migration plan aloud to Claude Code when she paused too long and the microphone shut off. She has two more steps to explain and would rather not type them or start over.

Tap mode in Claude Code CLI voice dictation, enabled with `/voice tap`, lets her resume a recording that stopped by itself. Her words are still in the prompt, unsent. She puts the cursor at the end of them and taps `Space` to record again. When she taps once more to stop, Claude Code sends all of the text, old and new, provided that she added at least three words.

Resuming works only if she hasn't edited the words, so she should hold off on fixing a typo until she has finished speaking. To send without adding anything, she presses `Enter`.